**New to context editing. Does the Claude API drop the biggest tool results first, to free the most room?**

Age decides it, not size. When the tool result clearing strategy `clear_tool_uses_20250919` activates, the API works from the oldest tool interactions forward and preserves the newest ones. How many survive depends on `keep`, which counts tool use/result pairs (a call Claude made plus the result returned for it) and defaults to 3. To hold on to five pairs, write:

```json
{
  "type": "clear_tool_uses_20250919",
  "keep": {"type": "tool_uses", "value": 5}
}
```

Two kinds of older interaction are spared: those of tools named in `exclude_tools`, and calls you answered with `status: "running"` along with their results. Context editing is a beta feature that uses the `context-management-2025-06-27` header.